A QA lead at a chatbot-hosting reseller has a puzzle. Anthropic requires her organization to charge every model request to a customer, but she shouldn't charge real customers for trial runs, and she can't pay for requests the usual way.

Her organization is limited to billing customers, a restriction on some organizations that pass Claude API access on. Linked billing, a beta feature of Claude Platform OAuth, allows for this case. While the OAuth app's status is **Testing**, she can bill a user profile (a record that stands for a customer) linked to the organization that owns the app. The profile's `access_type` must be `passthrough`. With any other app status, those requests get `linked_billing_required`, so the trial runs belong in the Testing period.

Questions about the limit go to Anthropic support, or to her Anthropic account team if the organization has one.